**Q: Has anyone measured what happens if you stop asking Claude Sonnet 5.5 to reason and produce JSON at once, and break the job in two?**

Yes, Anthropic tested that split on reasoning tasks with Claude Sonnet 5.5: one request obtains the answer, and a second request produces the JSON. Quality was good on both counts. Answer accuracy was high, and so was JSON compliance.

The price was steep, though. Cost and latency were both very high. Before accepting that, try a single request with adaptive thinking and structured outputs (schema-matching JSON) where they're available. Ending the system prompt with `Think the problem through before you answer.` brings `high` effort close to `xhigh` accuracy for a modest increase in output tokens.